**Who writes the popular agent skills on skills.sh? I assume it's all framework maintainers.**

Not entirely. skills.sh is a registry for discovering and installing agent skills, built on top of Anthropic's open Skills spec by Andrew Qu, Vercel's Chief of Software. In an interview with Anthropic, Qu was asked what had surprised him most about what people were building with skills. His answer concerned authorship: "The most surprising thing, and I think it's amazing, is that some of the most popular skills are actually written by non-developers." He said "some" of the most popular skills, so the remark does not mean that non-developers write most of them, and he gave no overall proportion.